"I already pay for Claude every month, so why am I being asked for money again?" Tomás, a freelance translator, had this reaction when he opened the Claude Console to try scripting batch translations and saw a prompt to add credit.

The prompt is not a mistake. Use of the Anthropic API is billed separately from a Claude plan, which means the Console can ask a person to add credit even when that person is already a paying Claude subscriber. Tomás adds credit on the Console's Billing page so that his requests go through. One exception is worth checking first: Max, Ultra, and Team plans come with monthly API credits, claimed by linking a Console organization to the plan.